**A session that killed itself mid-turn on Linux**

Linux releases of Claude Code earlier than v2.1.214 could be terminated by their own shell command: a process-killing pattern that also matched Claude Code ended the session mid-turn. From v2.1.214, Claude Code runs the pattern through `pgrep` first and declines to execute the Bash tool call when its own process ID turns up. The refusal happens only on Linux, and the commands it covers are `pkill` and `pkill -f`.